A fitness-coaching company runs services in several languages against Claude Models on Google Cloud (Anthropic managed). Ordinary chat works, yet calls that create or look up per-user records fail, and the Ruby service raises `NotImplementedError`.

These are user profile calls, and older SDK clients fail at them on this Anthropic-operated platform. Five clients send the calls to the workspace URL:

- Python before 2.3.0
- TypeScript `@anthropic-ai/google-cloud-sdk` before 1.1.1
- Java before 3.3.0
- C# `Anthropic.GoogleCloud` before 1.0.1
- PHP before 1.3.0

Two others fail differently. Go before 2.3.0 has only `client.Beta.UserProfiles`, and Ruby before 2.3.0 raises `NotImplementedError`.

The company should compare each service's SDK version with these thresholds and move to the latest client. The alternative is to call the organization-level base URL.